After a department reorganization, a legal ops director has three settings to update: an approver, the intake path and the output format. She worries that a bulk edit will overwrite something before she sees it.

The `/ai-governance-legal:customize` skill, in the AI Governance plugin of Anthropic's anthropics/claude-for-legal repository, sets a fixed order for every change. Claude is told to show the current value, ask for the new value, explain what changes downstream, confirm, and only then write it to the config.

One of the skill's guardrails is "One change at a time." When a user brings several edits, Claude is to handle them sequentially and confirm each before moving on, without re-asking the whole setup interview. For the director, that means three short rounds, each showing the old value and ending in a confirmation before the write.